An architecture firm's PHP portal adds floor-plan files to Claude Managed Agents (beta) sessions. While cleaning up for Claude API version `2026-10-21`, a developer plans to strip the type value from every call and every request, on the theory that the SDK now handles it all.

That plan is right in one place and wrong in another. The `type` argument of `$client->beta->sessions->resources->add()` defaults to `'file'`, so it can be omitted. If it is passed, it must be the string, because the single-case enum is no longer accepted. `withType()` follows the same rule and takes only the string.

Requests written as PHP arrays are a different matter. They are unaffected by the upgrade, and each one must keep its `'type'` key. The developer should drop the argument from `add()`, convert `withType()` calls to strings, and leave the arrays untouched.